The Bronto connector lets users ask Claude about coverage in their Bronto observability data. Questions can include which datasets are ingesting but unmonitored, which are heavily ingested but never searched, which have gone stale, and where errors are concentrated. Claude can audit monitoring, search and ingestion coverage per dataset, and it can pull org-wide error summaries at no search cost.